**Microsoft 365 connector in a Claude Cowork outside counsel review**

The Microsoft 365 connector shapes the deliverables of an outside counsel review in Claude Cowork, the workflow that examines an external law firm's billing and matter budgets. With it connected, the variance table, which lists the matters drifting against budget, lands as Excel. The talking points land as Word. Both files arrive ready for the conversation with the firm's relationship partner.